A digital pathology researcher suspects that cancer cell nuclei in one tumor group look larger and less round than in another, but "looks larger" will not survive a lab meeting. She needs numbers. Through the Owkin connector, Claude can draw on Pathology Explorer, Owkin's AI agent for H&E slides from TCGA, which reports three morphological features of the nucleus for each cell type it covers. `mean_area_{cell_type}` is the average area of the nuclei, `mean_circularity_{cell_type}` is their average circularity, and `mean_perimeter_{cell_type}` is their average perimeter. These are slide-level averages, available for lymphocytes, neutrophils, plasmocytes, fibroblasts, eosinophils and cancer cells. She can ask Claude for the mean area and mean circularity of cancer cell nuclei in each group. The integration is for Research Use Only.